Zero data retention (ZDR) for end customers on Amazon Bedrock works at the level of the AWS account. After an account is opted in, everything it sends to the models in AWS's program falls under ZDR. That program can be narrower than your terms with Anthropic, because it might not include every model the terms cover. End customers (your company's customers) who aren't eligible belong in a different AWS account, and so does your company's own usage. Leave that second account out of the opt-in.